Two students are building a tutoring app in Flutter for their final project. They want tutor and pupil to see each other on screen using Zoom's technology, and they need to know which library to pull into the project.

The package is `flutter_zoom_videosdk`, the Zoom Video SDK package for Flutter. The Flutter setup guide in the Zoom plugin, a partner-built Claude plugin in Anthropic's knowledge-work-plugins GitHub repository, installs it in two moves. First the students list it under `dependencies`:

```yaml
dependencies:
  flutter_zoom_videosdk: ^<version>
```

Then they fetch it from the command line:

```bash
flutter pub get
```

The guide writes `<version>` as a placeholder rather than naming a release, so the students fill in the package version they intend to use after the caret. The same guide lists a Flutter and Dart toolchain compatible with the wrapper version among its prerequisites.